**`organization_id` is listed as optional for fetching a Plugin version, so can I always skip it?**

Not always. If your key has no organization of its own, it must pass `organization_id` on every call to the Get Plugin Version endpoint, `GET /v1/organizations/plugins/{plugin_id}/versions/{version}`. Give the organization's UUID or its `org_`-prefixed ID, since a value in any other form returns a 400. The Plugins API is offered to Claude Enterprise organizations only, excluding those with HIPAA readiness enabled. A request that names the organization looks like this:

```bash
curl "https://api.anthropic.com/v1/organizations/plugins/$PLUGIN_ID/versions/$VERSION?organization_id=$ORG_ID" \
    -H 'anthropic-version: 2026-10-21' \
    -H "Authorization: Bearer $ANTHROPIC_API_KEY"
```